**Bare `WebFetch` rules and artifacts before Claude Code v2.1.268**

A bare `WebFetch` rule is the tool name with no `domain:` part, such as `"deny": ["WebFetch"]`. Before Claude Code v2.1.268, this form reached artifacts, the pages that the Artifact tool publishes on claude.ai. As a deny rule it blocked every artifact read, and as an ask rule it prompted before each one. From that version on, bare deny and ask rules don't apply to Artifact tool reads.